**Pairing a tool result with its call in MCP sampling**

Every tool result in Model Context Protocol (MCP) sampling has to point at an earlier tool call, and a shared string makes the link. Here `call_abc123` appears in both blocks:

```json
{"type": "tool_use", "id": "call_abc123", "name": "get_weather", "input": {"city": "Paris"}}
```

```json
{"type": "tool_result", "toolUseId": "call_abc123", "content": [{"type": "text", "text": "Weather in Paris: 18°C, partly cloudy"}]}
```

The call carries it as the unique `id` of `ToolUseContent`, and the result MUST repeat it as the `toolUseId` of `ToolResultContent`. Protocol version 2026-07-28 deprecated both types (SEP-2577), keeping them specified for twelve months or more.